Freelancer Rafael has a short deadline to deliver a Claude-based dashboard that tells a client's staff about their GitHub repositories. He opened an editor to start writing a function that fetches the repository list, then wondered whether someone had already built it.

With the Model Context Protocol (MCP), he can skip that work. MCP is a communication layer that provides Claude with context and tools. Rafael connects his server to a GitHub MCP Server, a wrapper around GitHub that already has the tools implemented. For example, such a server can hold a `get_repos` tool made of a schema and a function, and that function calls GitHub. His server talks both ways with Claude and with the GitHub MCP Server. He gains access to the GitHub functionality without writing the integration code himself.